Moving up within a tier is a Claude API cost lever: it means switching a workload from an older model to the current model in the same tier. A cost profile therefore flags any model that trails the current one by a generation or two. One caution accompanies the switch. Default effort differs by model, so requests that leave `effort` unset can run a level higher or lower once the model changes.